A Discord channel exists for each Model Context Protocol (MCP) working group and interest group, meant for quick questions and coordination, and responses there are best effort. GitHub Discussions in the modelcontextprotocol/modelcontextprotocol repository is the place for long-form technical discussion and is triaged weekly. A group may have its own Discussions category on request.